Camille inherits a half-finished feature and wants Claude Code on her laptop to carry the pull request through review. She checks out the branch and types `/steward`, but Claude doesn't begin a watch, its ongoing work on a pull request. On the pull request page she notices the label `claude-pr-steward-watching`.

That label is the reason. Claude Code doesn't start a watch on a pull request that has a PR Steward label, and `claude-pr-steward-watching` is one example of such a label.

Taking over the pull request takes two steps: Camille stops PR Steward, and she pulls the branch. With the cause fixed, she types `/steward` to start the watch with no second review, adding any base branch she named before. If Claude's message had said to run `/ship` again, she would type `/ship`.